**Custom tools run on the client side, approved or not paused at all**

A custom tool in Claude Managed Agents (beta `managed-agents-2026-04-01`) is declared on the agent with `"type": "custom"` and executed by the client once the agent's call is allowed. If the `agent.custom_tool_use` event paused with `"evaluated_permission": "ask"`, replying `allow` settles the permission only. The client then runs the tool and posts what it produced to `/v1/sessions/$SESSION_ID/events`:

```json
{
  "type": "user.custom_tool_result",
  "custom_tool_use_id": "sevt_abc123",
  "content": [{ "type": "text", "text": "No linting errors found." }]
}
```